The Claude API's beta Archive Federation Issuer endpoint can be called with curl as an empty POST that carries a bearer token. `$FEDERATION_ISSUER_ID` is the ID of the registered external OIDC identity provider to archive.

```bash
curl https://api.anthropic.com/v1/organizations/federation_issuers/$FEDERATION_ISSUER_ID/archive \
    -X POST \
    -H 'Content-Length: 0' \
    -H 'anthropic-version: 2026-10-21' \
    -H "Authorization: Bearer $ANTHROPIC_API_KEY"
```

Despite its name, `$ANTHROPIC_API_KEY` must hold an OAuth access token with the `org:admin` scope. An Admin API key is not accepted.